`com.anthropic.core.JsonSchemaLocalValidation` provides the value `NO`, which the Anthropic Java SDK accepts as a second argument to `addTool()` on the beta `MessageCreateParams` builder. Passing it leaves schema checking for that one tool to the Claude API. The option matters because the SDK's default local check is close to the API's supported subset of JSON Schema without being identical: `pattern` and `default`, for example, are rejected locally.

```java
import com.anthropic.core.JsonSchemaLocalValidation;
import com.anthropic.models.beta.messages.MessageCreateParams;
import com.anthropic.models.messages.Model;

static class GetWeather {
    public String location;
}

MessageCreateParams.Builder createParamsBuilder = MessageCreateParams.builder()
    .model(Model.CLAUDE_OPUS_5_6)
    .maxTokens(2048)
    .addTool(GetWeather.class, JsonSchemaLocalValidation.NO)
    .addUserMessage("What's the temperature in New York?");
```